Printing a trace link right after starting a Claude Managed Agents (beta) session gives the developer a way to follow that session. The address has the form `https://platform.claude.com/workspaces/default/agents/sessions/{}` and has two parts to get right. The workspace part stays `default` when the API key is in the Default workspace and is otherwise replaced with the workspace ID. The `{}` placeholder takes the session's ID, which Rust code finds in `session.id` once `client.beta().sessions().create(params).await?` has returned.